The `termination-review` skill in the employment-legal plugin of Anthropic's claude-for-legal repository gives a reason for asking non-lawyers about attorney review. Its message to the user opens: "Terminating an employee has legal consequences — wrongful-termination, discrimination, retaliation, and wage-law claims all trace back to how this decision is structured." That statement comes just before the question of whether an attorney has reviewed the termination, and it is the skill's justification for gating a "Go" recommendation.